The `betas` argument of the `anthropic_beta_agents` data source, part of the public beta Anthropic Terraform provider, is an optional List of String. Its values are sent in the `anthropic-beta` header. They are additions: `managed-agents-2026-04-01` is always sent, and the values in the provider's own `betas` setting are sent as well. Leaving the argument out does not remove `managed-agents-2026-04-01` from the header.

```hcl
data "anthropic_beta_agents" "agents" {
  betas = var.extra_betas
}
```